**What does the budget webhook send, and how often?**

*`session.budget_reached` in Claude Managed Agents: does it keep firing while the session is paused? And how do I tell which session it's about?*

It fires once, when a session hits its budget, which is the enforced cap on that session's list cost. It isn't a recurring reminder during the pause. The payload names the session, and that lets a supervisor process make a decision for that specific run.

The supervisor has two basic choices. It can raise `max_list_cost` above the consumed cost with `sessions.update`, and the session then resumes the interrupted turn on its own with no follow-up message. Or it can let the session stay paused, with its files, tool state, and conversation intact. Session budgets use the `managed-agents-2026-04-01` beta header.